Dispatchers at an elevator-repair company lean on Claude for part lookups all shift, so the developer needs to replace an aging credential without cutting them off. The worry is whether the old and new credentials can exist at the same time.

They can. A Claude Enterprise MCP tunnel can hold more than one connect token and more than one certificate authority (CA), which fixes the order for rotating either:

1. Deploy the new connect token or CA.
2. Only afterward, have an Owner revoke the old one.

The second step belongs to someone with the Owner or Primary Owner role. That person opens **Organization settings > Tunnels** in claude.ai, goes to the tunnel's page, and chooses **Revoke** from the three-dot menu of the old token or CA. If the credential leaked, responding to the leak comes before anything else.